**Q: I'm an engineer at a Claude Enterprise company, and I've been hunting through the Claude Console for a place to generate an analytics key. Am I looking in the wrong spot?**

Yes. For a Claude Enterprise organization the setup happens in claude.ai, and the person who does it is the organization's primary owner. Send them this request, in this order:

1. Turn on the Analytics API in claude.ai.
2. Create a key with the `read:analytics` scope, also in claude.ai.

That key is the credential a Claude Enterprise organization sends to the Usage and Cost Analytics API, the beta API that reports historical token usage through `GET /v1/organizations/analytics/usage` and USD cost through `GET /v1/organizations/analytics/cost`. Console Admin API keys are the credential for Claude Console organizations, which are a different organization type.